Building a process in Fibery and checking how well a Fibery workspace is put together are handled by two separate parts of a single Claude plugin. Construction and changes to a Space belong to `fibery-architect`, while health checks of a workspace or Space belong to `fibery-health`. Those two components are what the marketplace on claude.com lists as included in the plugin named Fibery.